A craft brewery's operations agent, built on Claude Managed Agents, calls an in-house function that reads fermentation tank temperatures. The TypeScript backend catches each request, runs the function, posts the answer and reopens dropped connections, all with code the developer would rather delete.

The session tool runner in `@anthropic-ai/sdk` covers those jobs. Given a session ID and the tool implementations, it runs the custom tool calls that are allowed, sends their results and reconnects by itself.

```typescript
// readTank is built with betaZodTool and named as on the agent
const runner = client.beta.sessions.events.toolRunner(session.id, {
  tools: [readTank],
  maxIdleMs: 0, // no idle timeout
});
```

Upgrade to the latest SDK first, because an older runner can run a call that was denied. The brewery also keeps its own event loop beside the runner, which neither sends confirmations nor shows the agent's messages.